`client.beta.files.list` is the Python SDK call that lists the deliverables of a Claude Managed Agents (beta) session. It goes through the `beta` namespace and passes the beta header explicitly, because filtering by `scope_id` requires `managed-agents-2026-04-01`. The download call, `client.files.download`, takes a file ID. Here `session` is an existing session:

```python
from anthropic import Anthropic

client = Anthropic()

files = client.beta.files.list(scope_id=session.id, betas=["managed-agents-2026-04-01"])
for file in files:
    print(file.id, file.filename)

if files.data:
    content = client.files.download(files.data[0].id)
    content.write_to_file("/tmp/output.txt")
```